Whether a rejected Compliance API request uses up rate-limit quota depends on why it was rejected. No quota is spent when the key is absent, unknown, or of the wrong kind, such as a Claude API key where a Compliance Access Key or Admin API key is needed, because these are authentication failures. One unit is spent when the key is valid but lacks the scope the endpoint requires, which yields a 403. A missing-scope 403 that costs nothing comes from Security posture, the endpoint that tests scope first.